Claude Security scans run on Claude Mythos 5.1 for all Enterprise customers. Anthropic calls Claude Mythos 5.1 its "most cyber-capable model." According to the company, customers get Mythos-quality vulnerability findings from these scans without needing direct access to the model. Claude Security is Anthropic's product for scanning a codebase, validating findings, and suggesting patches.